An orchard-management app shows an "out of funds" banner only when its session stops with `budget_reached`. One day the harvest-report job hit its cap, the banner stayed hidden, and the session said `requires_action`.

Both readings are normal for dynamic workflows, the Claude Managed Agents beta (header `managed-agents-2026-04-01`) in which an agent writes a program that runs many agents. An execution of that program is a workflow run. At the session's budget, each open run pauses and the session goes `idle`. It reports `budget_reached`, unless a tool call is waiting too, in which case it reports `requires_action`.

The app should not read `requires_action` as proof that budget remains. It should answer the waiting tool call, and it may also need to raise or remove the budget so that the runs paused by the budget resume.